`ExecuteAsync` runs a tool directly from C# code, which is needed after taking over a turn in the Claude API's beta tool runner. A takeover happens when the loop body calls `PushMessages()` or `SetParams()`, and the runner then does not execute that turn's tool calls. With `toolUseBlock` holding Claude's tool request, the call looks like this:

```csharp
var toolResult = new BetaToolResultBlockParam(toolUseBlock.ID)
{
    Content = await getWeatherTool.ExecuteAsync(toolUseBlock, default),
};
```

Both the assistant message and this result must be pushed. Without them, the conversation makes no forward progress.